Porting a tool loop from Python to TypeScript can change its behavior even when the code looks equivalent. Suppose each version raises the token limit mid-loop in the beta Claude SDK tool runner. In Python the current turn's assistant message and tool result are still added to the history for you. In TypeScript the call below flags state as modified, and both are discarded for that iteration:

```typescript
runner.setMessagesParams((params) => ({ ...params, max_tokens: 2048 }));
```

The difference lies between TypeScript's `setMessagesParams()` and Python's `set_messages_params()`, which preserves the automatic append.